A food-delivery company uses a cloud load balancer that sends requests straight to pod addresses, bypassing the Kubernetes Service. Its menu-import agent's server runs as two pods, and occasionally a request lands on one that isn't ready for it.

Self-hosted Claude Managed Agents requires that traffic go only to servers that are ready. The `cma-server` Service already does this, so an ingress that routes through the Service needs nothing extra for it. A load balancer that reaches the pods directly takes on the job itself: it must probe this path on each pod and skip any pod that returns `503`.

```
/cma-server/readyz
```

Note the difference from `/cma-server/healthz`, which is the path for checking the TLS setup from outside the cluster with `curl`. The per-pod readiness probe is `readyz`.